**Rebuilding a refused fast mode request by hand**

Standard speed on a fallback model comes from removing one field before your code resends a refused Claude API request. Removal is safe for a credit token: the token remains valid afterward, although introducing the field where the first request had none invalidates it. The field is `speed`. Leave it in place solely when fast mode is available to you on the fallback model, together with whichever beta it requires.